**Troubleshooting checklist, please: the Claude Java SDK says my structured outputs class is invalid, and I suspect it found no properties.**

Each class needs at least one property for its JSON schema, and validation fails when no field or getter method can supply one. Check for these causes:

1. The class declares no fields and no getter methods.
2. Every `public` member carries `@JsonIgnore`, the Jackson annotation that excludes a member from the schema.
3. The remaining members are non-`public`, and none has `@JsonProperty`, which is what includes a non-`public` member.
4. A field uses a `Map` type, which produces an empty `"properties"` field.

This class shows the third cause:

```java
static class Summary {
    private String text;
}
```

Making `text` `public`, adding a `public` `getText()` method, or annotating the field with `@JsonProperty` gives the schema a property.